**Showing what an edit would change**

A documentation editor, Aisha, writes a Claude Code mod that proposes wording fixes. She needs readers to see the before and after together, and her workaround prints the old sentence in one color and the new one below it in another.

A diff is the better fit, and the mod's `Code` element draws one. She sets `format: 'diff'` and puts one or more unified diff hunks in `source`. In the hunk below, an `@@` line comes first, then a removed line starting with `-` and an added line starting with `+`, between two unchanged lines:

```javascript
Code({
  format: 'diff',
  source: '@@ -1,3 +1,3 @@\n # Mods\n-A mod is a plugin.\n+A mod is a plugin that runs code.\n Read on.',
})
```

The VS Code extension is the exception: there this JavaScript shows `source` as plain text, without diff shading.